Each response that comes back from an AI model like Claude is the product of one underlying process. That process stands behind every output and operates during the moment after a message is sent, when the AI appears to be "thinking." Its name is prediction, which Claude Academy gives as the general answer to how such models work, whatever the version.